**Q: Am I right that the "legal compulsion" carveout in triage-nda comes with a notice condition?**

Yes. In the triage-nda skill of Anthropic's Legal plugin (repository anthropics/knowledge-work-plugins), legal compulsion is one of five standard carveouts, the exceptions to confidentiality that the screening checklist says an NDA should contain. It is the right to disclose confidential information when required by law, regulation or legal process. The condition attached is notice to the disclosing party, and that notice applies where it is legally permitted. The other four carveouts on the checklist are public knowledge, prior possession, independent development and third-party receipt.